# Design note: availability, placement, and retention for Claude Managed Agents

**Purpose.** This note records the platform constraints that a team should know before building on Claude Managed Agents.

**Release status.** The feature is in beta. Its beta header is `managed-agents-2026-04-01`.

**Platforms.** Beta access exists on Amazon Bedrock, the Claude API, Claude Models on Google Cloud (Anthropic managed), and Claude Platform on AWS. All four carry the same beta status.

**Where the work runs.** A session is a running agent instance that performs a task, and an environment configures where sessions run. The design has two options for the environment: an Anthropic-managed cloud sandbox, or a self-hosted sandbox on the team's own infrastructure.

**Data retention.** Managed Agents is not eligible for zero data retention (ZDR). One exception applies: self-hosted Managed Agents under Legacy ZDR. Sessions are stateful resources, and a session's transcript persists until you delete it, so any plan for removing transcripts needs an explicit deletion step.

**Model choice.** The supported model IDs, grouped by name, are:

- Fable: `claude-fable-5-2`, `claude-fable-5-1`, `claude-fable-5`
- Mythos: `claude-mythos-5-2`, `claude-mythos-5-1`, `claude-mythos-5`, `claude-mythos-preview`
- Opus: `claude-opus-5-6`, `claude-opus-5-5`, `claude-opus-5`, `claude-opus-4-8`, `claude-opus-4-7`, `claude-opus-4-6`, `claude-opus-4-5-20251101`
- Sonnet: `claude-sonnet-5-6`, `claude-sonnet-5-5`, `claude-sonnet-5`, `claude-sonnet-4-6`
- Haiku: `claude-haiku-5-5`, `claude-haiku-4-5-20251001`

Two of the twenty IDs carry a date suffix, `claude-opus-4-5-20251101` and `claude-haiku-4-5-20251001`, and configuration should reproduce them as listed.